A solutions architect preparing for a career conversation cares less about daily activity than about ratings, plans and team targets. He checks whether Claude would have operations for reading those too.

It would, through the Find Your Great connector on the Claude marketplace, which gives Claude read-only access to a person's Find Your Great work record. Besides its activity and impact tools, the listing names these:

```
get_evaluation_detail
get_score_history
get_member_scores
get_member_detail
get_member_impact_chain
get_team_detail
get_team_goal_detail
get_plan_detail
get_great_detail
get_value_barrier_detail
get_company_research
```

These eleven belong to a set of 44 tools that the listing describes as all read-only. Although three names contain "member", the listing states that every tool is scoped to the account that authorized the connection and can never read another member's data. The architect decides which data scopes, such as Career Signals or Plans & Goals, to grant on the consent screen.